# Help Channel Thread: "Do We Have EFS Access Yet?"

*A company is setting up Enterprise Frontier Safeguards (EFS) for its customers on Claude Platform. Its Organization Admin, Tomas, asks a colleague for a second look.*

**Tomas:** I finished the EFS card in the Verification Portal. How do I tell whether access came through?

**Ines:** Open platform.claude.com/settings/programs in the Claude Console and find **Enterprise Frontier Safeguards**. A **Configure** button means the organization you have selected has access.

**Tomas:** There's no button.

**Ines:** Which organization is selected? It should be the one carrying customer traffic. If the portal created or linked another organization for customer use, every remaining step belongs in that one.

**Tomas:** It linked another one. I switched, and still nothing.

**Ines:** Reload in a few minutes. If it stays missing, look at the cases that need another step.

**Tomas:** It's there now. Can I register our encryption key?

**Ines:** Check first. Go to platform.claude.com/data-controls/retention and select **Organization**. Is **Encryption keys** listed?

**Tomas:** Not yet.

**Ines:** Then hold both the key registration and the workspace creation. Customer-managed keys are optional, but access can lag by a day, whether the key is ours or a customer's. After a day without it, ask the account team or contact support.

**Tomas:** Anything else before moving on?

**Ines:** One history question. If this organization has EFS only for our own use, or once did, the Anthropic account team should confirm that we can offer it to customers. A company with no account team goes to the sales team at claude.com/contact-sales.

**Tomas:** And if the portal had offered no other organization?

**Ines:** For an organization that processes protected health information (PHI), that means stopping and asking the account team.